Step 4 of the cost-reduction search for a Claude-powered app is limited to one cell, meaning one model-and-effort pairing cheaper than the current choice, tested after prompt tuning. It does not re-open the search. Two outcomes are possible. If the cell passes the eval at a cost below the incumbent's, it becomes the configuration that the final confirm run tests. If it does not, the incumbent stands.